An internal dashboard that shows why certain prompts were declined needs more than the fact of a refusal. With the Anthropic PHP SDK, a Claude API message whose stop reason is `'refusal'` also carries a category, which can be null, and an explanation. A small helper returns both, or nothing when the conditions aren't met:

```php
function refusalReason($message): ?array
{
    if ($message->stopReason === 'refusal' && $message->stopDetails !== null) {
        return [$message->stopDetails->category, $message->stopDetails->explanation];
    }
    return null;
}
```

The structured object that holds the two values is `$message->stopDetails`.